**Q: Are Managed Agents skills GA? Which header, which platforms?**

They are not generally available yet. Skills in Claude Managed Agents, the reusable filesystem-based resources that give an agent domain-specific expertise, are in beta. The beta header is `managed-agents-2026-04-01`.

Four platforms support them, each with beta status:

- Claude API
- Amazon Bedrock
- Claude Platform on AWS
- Claude Models on Google Cloud (Anthropic managed)

The delivery mechanism differs on one of these. On Amazon Bedrock, agents get their skills from folders, without the Skills API or a GitHub repository.